**Q: I thought that being on Claude Enterprise was all it took to read Security posture data through the Compliance API. Why is my manager talking about a parent organization?**

Claude Enterprise is one of three conditions. Security posture, the claude.ai page that compares your settings with Anthropic's recommended controls, must also be available to the organization, and the organization's parent must have the Compliance API enabled.

With all three met, the Activity Feed records the organization's attestation activities (people recording, changing or clearing a statement about a control), and the results endpoint returns its results. Some organizations that meet all three still receive 404 from the endpoint.

Reading either one also takes a Compliance Access Key with the matching scope: `read:compliance_activities` for the feed, `read:compliance_org_data` for the endpoint, or `read:org_audit` for both.